**Acknowledging a search for "install"**

Searching a docs site for "install" takes a click on the box tagged `ref_3`, the typed word, and Enter. With the Claude API's browser use tool, all three can come in one assistant turn, and a short text is enough to answer the click:

```json
{
  "type": "tool_result",
  "tool_use_id": "toolu_01D7FLrfh4GYq7yT1ULFeyMV",
  "toolset_name": "browser",
  "content": "Clicked element ref_3."
}
```

The `type` and `key` results join it in the same `user` message, and the latter also carries the tab's new URL in a `browser_state` block. The whole turn is a batch action.